# Fund Health in Claude for Financial Advisors: What It Is and Whose Finding It Is

Claude for Financial Advisors is a plugin from Anthropic that gives financial advisors ready-to-run workflows for Claude Cowork. Its skills are plain instructions, and they draw live data from the tools a firm already uses through third-party connectors. The code lives in the GitHub repository anthropics/claude-for-financial-advisors, which describes the project as a reference implementation that is not actively maintained.

One rules file in that repository, `partials/rules/fund-health.md`, governs fund-health content. The term covers two things that a connected platform returns about a portfolio's holdings: its health flags on the funds held, and the fund ideas beside those flags. This content can arrive through more than one read of the platform. It may come from the platform's fund-health read, or from a further read such as concentration and flagged issues. The rules apply the same way in either case.

The file treats fund health as the platform's finding about the holdings as they stand. Claude is therefore told to report it attributed to the platform. Each flag carries a † mark, and one line beneath states that the platform flagged it and that it is not a recommendation.

The wording of a flag is also restricted. The rules tell Claude to present a flag as something to discuss, and never as a move on the holding. Review, swap, trim and sell are the moves the file names as off limits. This matches the plugin's stated division of labor, in which Claude gathers, organizes, summarizes, compares and presents information, while the advisor exercises judgment, makes the recommendation and gives the advice.